**Q: I pasted my repo's URL into Claude and got "Claude cannot access that resource." The repo definitely exists. What's going on?**

In Claude's GitHub integration, that message means Claude couldn't reach the repository you picked or pasted. Since yours exists, it's most likely private and Claude doesn't have access to it yet. The message in the **Add content from GitHub** dialog includes a **here** link that opens the Claude GitHub App installation page on GitHub. There you can grant access yourself, either to all of your repositories or only to specific ones. For a repository owned by a GitHub organization you don't administer, request access instead, and the organization's administrators receive an email notification from GitHub. After access is granted, pick the repository again.